**Which Claude models can see finer detail in an image, and what must I switch on?**

Claude 4.7 and later models, such as Claude Opus 5.6, belong to the high-resolution tier, and there is nothing to enable. The support is automatic, with no beta header and no client-side opt-in. All other models, Claude Haiku 4.5 among them, use the standard tier. Each tier caps the image's long edge and its visual tokens (28×28-pixel patches):

| Tier | Models | Max long edge | Max visual tokens |
| --- | --- | --- | --- |
| High-resolution | Claude 4.7 and later | 2,576 px | 4,784 |
| Standard | All other models | 1,568 px | 1,568 |

By default, an image over either limit is downscaled before processing.